**`ClaudeSDKClient.toggle_mcp_server()`**

`toggle_mcp_server(server_name, enabled)` enables or disables an MCP server in the middle of a Python Agent SDK session. It is an async method of `ClaudeSDKClient`, and `enabled` is a boolean. Disabling a stdio, SSE, or HTTP server has two effects: the server's tools are removed, and your choice is saved for the project.

```python
async def toggle_mcp_server(self, server_name: str, enabled: bool) -> None
```